A museum's exhibit-writing tool has two screens for the same agent run. One is an archive tab showing everything the agent has done so far, and the other is a panel that updates as new text arrives. The developer expected one call to feed both.

For Claude Managed Agents, the Java SDK (under its `client.beta()` namespace) offers a separate read for each job:

```java
// archive tab: past events
client.beta().sessions().events().list(session.id()).autoPager();

// live panel: events over SSE
client.beta().sessions().events().streamStreaming(session.id());
```

`list(...).autoPager()` walks the events that the session has already recorded. `streamStreaming(...)` tails live events over SSE (server-sent events). If the live panel drops its connection mid-session, the reconnect uses both calls together: open the stream, list the history, then tail live events and skip the ids already seen.